**When only one channel or workspace needs a service**

If a service should be available to Claude in a single Slack channel or workspace, skip the **Claude's connectors** tab and work from that place's own page. There, **Add** under **Claude's access** followed by **Connector** opens a dialog whose **Connectors** tab lists services under **Connect new**, plus **Custom connector** for unlisted ones. After **Continue**, supply the dedicated account's credential and press **Connect**. These place pages are found in Claude Tag's organization settings, on the **Channels** tab under **Claude's access**.